**Q: So I switched my Claude API code to pass whole message objects around, which is great for tools, but now I've got a pile of blocks when all I want is to print Claude's answer for the user. What's the tidy way to get words out?**

Write a small helper that keeps the text blocks and joins them. In Python:

```python
def text_from_message(message):
    return "\n".join(
        [block.text for block in message.content if block.type == "text"]
    )
```

It goes through `message.content`, selects every block whose `type` is `"text"`, and joins their `text` values with newlines into one string. Blocks of any other type are skipped. Call it when you need readable output, such as displaying the final response, and keep the full message object for the rest of your code.